**Reading a savings table: one Claude configuration, five percentages**

A measured migration of a Claude app on a frontier-hard eval produced one winning configuration and several figures for how much it saved. The table sorts them by comparison and measurement basis.

| Comparison | Cheapest single selection pass (harness ledger) | Fresh-run means (harness ledger) | Re-priced as the API bills cached tokens |
|---|---|---|---|
| Same model at high effort | -50% | -46% | a few points smaller |
| Old-model baseline | -48% | -43% | about -40% |

**First column.** A selection pass is a run made while choosing among candidate configurations. The cheapest one sits at the favorable end of the spread, and here it inflated the saving by four points in the top row and five in the bottom row.

**Second column.** Fresh-run means average new runs of the chosen configuration. An eval-driven cost search takes its published savings and quality figures from the fresh runs of its pre-registered confirm, the closing test whose terms are fixed in advance. On the ledger basis, the reportable results are therefore 46% cheaper than the same model's high setting and 43% cheaper than the old model.

**Third column.** The first two columns priced both arms with the eval harness's own token ledger, which can count cache reads and writes differently from API billing. Pricing both arms the API's way, with exact token counts from the cache breakpoints, shrinks the reductions and brings the baseline comparison to roughly -40%. Either accounting gives a like-for-like comparison, because both arms share it.

When quoting any figure from such a table, name the comparison and the billing basis alongside it.